**Enforcing security, scoping and locking rows in a Salesforce query**

To make a SOQL query fail when it references a field that the user can't see, add the clause that enforces field- and object-level security, `WITH SECURITY_ENFORCED`. A filter scope of `team`, `delegated`, `my_territory`, `mine_and_my_groups`, `mine` or `everything` is chosen by placing the value after `USING SCOPE`. Locking the rows that a query returns for the length of the transaction is the job of `FOR UPDATE`, a clause that Anthropic's claude-tag-plugins salesforce plugin says seldom helps when calling Salesforce over REST.

```
SELECT Id FROM Account USING SCOPE team
```